Fixing a failing test takes several kinds of action: locating files, searching their contents, reading them, changing them and rerunning the test command. An agent in Claude Managed Agents, Anthropic's beta agent harness, has built-in tools for all of this within its sandbox. The file side is handled by file operations, which are read, write, edit, glob and grep. Running the shell command is the job of the Bash tool.